Prose reasoning followed by a JSON object at the very end is a common shape for Claude Sonnet 5.5 replies to multistep tasks such as ranking items. A parser fed the whole reply breaks on it, although the closing JSON usually contains the correct result. Replies look like this when the Claude API request doesn't use structured outputs, which would limit the text to JSON alone, and relies on prompt-requested JSON.